**Q: I prepaid a year of Claude Pro and have many months left. If I upgrade to Ultra now, do I just lose that money?**

Not if you meet two conditions. When you move from an annual Claude Pro plan to the Ultra plan and the remaining balance on your annual Pro plan is greater than your Ultra plan price, you receive a credit to your account for the remaining balance. That credit is applied to future subscription costs. The second condition concerns your address: to receive the credit, the billing address used to purchase Ultra must be the same as your previous subscription's billing address. Subscriptions made through Google Play are handled differently, with unused value converted into extra days on the new plan.